Holding a zero data retention (ZDR) arrangement with Anthropic does not change how Skill definitions and Skill execution data are kept. Both are retained according to Anthropic's standard data retention policy. The reason is that ZDR arrangements do not extend to Agent Skills, the Claude capability built from reusable packages of instructions, scripts and templates.